Two situations call for your Anthropic account team when you verify customer-owned storage for Enterprise Frontier Safeguards (beta). One is a shared Amazon S3 bucket: if a different workspace already feeds it, fresh objects prove nothing about the workspace you just changed, so check with the team before real traffic flows. The other is silence: 4 hours have passed since the change and nothing new has arrived under the `slab/` or `safeguards-data/slab/` prefix.